**`CLAUDE_CODE_DISABLE_NONESSENTIAL_TRAFFIC` on older Claude apps gateway hosts**

`CLAUDE_CODE_DISABLE_NONESSENTIAL_TRAFFIC=1`, set in the container environment, turned off the startup telemetry that the Claude apps gateway host process sent before Claude Code v2.1.227. The host process is the Claude Code CLI running `claude gateway`, and that telemetry included details such as product version and platform. From v2.1.227 on, the host process doesn't send telemetry to Anthropic.

```
CLAUDE_CODE_DISABLE_NONESSENTIAL_TRAFFIC=1
```